# Briefing: Planning a Zoom Meeting SDK for Web Integration

**Subject.** Three planning points drawn from `zoom-meeting-sdk-web`, a skill in the partner-built Zoom plugin kept in the anthropics/knowledge-work-plugins repository. The skill covers the Zoom Meeting SDK for Web, which embeds Zoom meetings in web applications through either Client View (full-page) or Component View (embeddable).

**1. Authorization for external meetings.** The skill records an authorization change dated March 2026. Under it, an app that joins external meetings needs one of two kinds of token, OBF or ZAK. Planning should establish early whether the app will join meetings outside its own account, since the skill names missing OBF/ZAK requirements for such meetings as a common failure point.

**2. HD features.** Higher-end meeting features depend on SharedArrayBuffer, whose setup the skill covers together with COOP/COEP headers in `concepts/sharedarraybuffer.md`. The skill states that SharedArrayBuffer is required for:

- video at 720p/1080p
- gallery view, showing 25 videos
- virtual backgrounds

If any of the three is on the requirements list, SharedArrayBuffer setup belongs in the plan.

**3. Event handling.** The way an app listens for meeting events follows from the view that it uses. According to the skill, Client View relies on `inMeetingServiceListener()`. Component View instead offers `on()` and `off()`. The skill documents event listeners separately for each view, so the choice of view should be settled before event code is written.

**Further reading.** The skill links to `RUNBOOK.md`, described as a 5-minute preflight and debugging checklist, and to Zoom's official documentation at https://developers.zoom.us/docs/meeting-sdk/web/.